**I can't add my old Claude Science work to Claude yet, and my app access is over. Is it safe to delete the data folder to free up space?**

Don't delete it. Keep your Claude Science folder, which is `.claude-science` or any other data location you chose, because it may hold the only copy of your work from the standalone Claude Science app. The end of app access doesn't close the door on moving: if your organization allows adding app work to Claude later, you can still add yours from that folder, and you don't need the app to do it.

One deadline does apply. Organizations with HIPAA compliance enabled can't add work after March 31, 2027.